When an Eon-protected resource has a ransomware, malware, or data-anomaly finding, the restore target is its last verified-clean recovery point. The Eon plugin in the Claude marketplace includes a skill that investigates such findings and builds a remediation playbook for returning affected resources to that point. This skill goes by the name ransomware-remediation.